**Q: Attached a CSV in the desktop app, Claude says it can't see it. Self-hosted runner, Vertex backend. Why?**

File attachments don't travel to that kind of session. In a Claude Code self-hosted environment (public beta on Team and Enterprise plans) whose runners send model requests to Google Cloud's Agent Platform, formerly Vertex AI, or to Amazon Bedrock, files a developer attaches in claude.ai, the mobile app, or the desktop app never reach the session. The limit also runs the other way: Claude can't hand files back to you through the `SendUserFile` tool.

To get your CSV in front of Claude, add it to the repository the session works on, or place it on the runner, the machine or container that executes the session.